**Comparison: time-entry and billing-prep in the Referent plugin**

Through MCP (the Model Context Protocol), the Referent plugin lets Claude reach a law firm's clients, matters, tasks, time tracking, calendar, documents, and billing. Two of its skills deal with billable time, and they do different jobs with it.

| | time-entry | billing-prep |
|---|---|---|
| Purpose | Captures billable time into Referent | Assembles and reviews a pre-bill in Referent |
| When it applies | A user wants to log time, bill hours, record what they worked on, or reconstruct a timesheet from the day's work | Before an invoice goes to a client |
| Handling of narratives | Writes client-ready narratives | Audits narratives |
| Handling of time | Records it | Collects unbilled time, along with disbursements |
| Write-offs | Not part of its description | Flags write-off candidates |

A few billing terms make the table easier to read. A narrative is the written description of the work behind a time entry. A pre-bill is a draft of the bill that is reviewed ahead of invoicing. Disbursements are expenses paid out on a client's behalf, and a write-off is an amount that the firm decides not to charge.

Narratives show the division most clearly, since time-entry writes them in client-ready form and billing-prep audits them. A lawyer rebuilding a timesheet from the day's work needs time-entry. Someone gathering unbilled time and disbursements ahead of an invoice needs billing-prep.